**Checklist: keep, change or drop each field in a cache warm-up**

Building a Claude API prompt cache warm-up from an existing request means sorting its fields. The warm-up uses `max_tokens: 0`, which writes the cached prefix and returns no content.

**Keep**
- The system prompt and tool definitions, with `cache_control` on the last block shared with real requests.
- `thinking` and `effort` for adaptive-thinking traffic. Both are rendered into the prompt, so a mismatch can produce an entry that real requests never hit. Identical values let the warm-up match.

**Change**
- `max_tokens` to `0`.
- `messages` to a placeholder of any non-whitespace text, with no breakpoint on it.

**Drop**
- `stream: true`.
- `output_config.format`. The `effort` key in the same object stays.
- A `tool_choice` of `{"type":"tool"}` or `{"type":"any"}`.

Each dropped item causes an `invalid_request_error` alongside `max_tokens: 0`. Two more conditions give the same error: `thinking.type: "enabled"` (extended thinking, accepted only on Claude 4.6 and earlier models and on Claude Mythos Preview), and submission inside a Message Batches request.

In the Python SDK, with `claude-opus-5-6` traffic that runs adaptive thinking at high effort, the result looks like this:

```python
client.messages.create(
    model="claude-opus-5-6",
    max_tokens=0,                          # changed
    thinking={"type": "adaptive"},         # kept
    output_config={"effort": "high"},      # kept, without format
    system=[{
        "type": "text",
        "text": SYSTEM_PROMPT,
        "cache_control": {"type": "ephemeral"},
    }],
    messages=[{"role": "user", "content": "warmup"}],  # changed
)
```

The `thinking` and `effort` values here are examples. Whatever production sends is what belongs in the call.